Two colleagues in a pathology group compare notes on Anthropic's Bio-Research plugin. Lena has to draw a figure for a grant application, and Yusuf wants AI tools for studying tissue. Both ask what the plugin includes and whether alternatives are named.

Each need has its own category in the plugin, which is published in the `anthropics/knowledge-work-plugins` repository. For Lena, the Scientific illustration category includes the BioRender server, used for creating scientific illustrations. For Yusuf, the AI research category includes the Owkin server, described as AI for biology covering histopathology and drug discovery. Plugin files refer to these categories as `~~scientific illustration` and `~~AI research`, placeholders that stand for whatever tool the user connects.

As for alternatives, `CONNECTORS.md` lists no other options for either category; both rows show only a dash in that column.